**Q: The other Compliance API calls work fine for us. We can list organizations, roles and groups. But every single settings request returns 404, whichever linked organization I try. Is my URL wrong?**

Possibly not. The effective organization settings endpoint, `GET /v1/compliance/organizations/{org_uuid}/settings`, is switched on per parent organization, separately from the rest of the Compliance API. Having the other endpoints working doesn't mean this one is enabled, and a parent without access to it receives 404 Not Found.

That same 404 also covers unknown IDs, invalid UUIDs and organizations outside your tree. If all of your requests come back 404, contact your Anthropic representative.